A manufacturer's staff accounts live in Microsoft Entra ID, and its tooling team builds agents that draft equipment manuals on a self-hosted Claude Managed Agents server. The administrator wants developers to sign in from their shells with those accounts and is choosing the return address for the application.

Terminal login, which lets developers use the `ant` CLI under their own identity, normally uses the redirect URI `http://127.0.0.1/callback`. Entra ID needs another one. The administrator registers `http://localhost/callback` on the native ("public") application, which still has no client secret and uses the authorization code grant with PKCE.

The change has a second half on the developer's side. Each developer adds `-listen localhost:0` to the `cma-server-admin login` command, which runs from the top of the extracted archive with the server's URL, such as `https://cma.example.com`. The command opens the sign-in page in a browser and writes the `cma-server` profile.